Your agent's settings are the same after Claude Code's security check as they were before it. What you receive is written guidance about the Claude Managed Agents (beta) agent: the settings to change, each paired with the value recommended for it, the open questions that need your own answer, and an account of what went unread. This report-only behavior describes `/claude-api managed-agents-secure`, a subcommand of the `claude-api` skill that comes with Claude Code.